A developer at a furniture retailer is building a support assistant in Go. She wants code that Claude runs to be able to call her order lookup function, and she also wants to show Claude what a valid input looks like. She spends an hour searching the beta package of the Anthropic Go SDK for a flag to switch on.

There is no flag to find. The two features she needs on the Claude API are programmatic tool calling and tool input examples, and both are plain fields on `anthropic.ToolParam`. Neither needs the beta namespace or a beta header.

```go
AllowedCallers: []string{"code_execution_20260120"},
InputExamples:  []map[string]any{{"order_id": "A-1001"}},
```

She keeps the ordinary `anthropic.ToolUnionParam` tool list and sets those two fields on her tool. Because the tool sets `AllowedCallers`, she declares `CodeExecutionTool20260120Param` beside it in `Tools`.